Three kinds of HTTP detail are available after a raw Claude API call in C#: the status, the headers and the underlying `HttpResponseMessage`. A raw call is one that the Anthropic C# SDK makes through the `WithRawResponse` prefix, for example on an `AnthropicClient` with a `MessageCreateParams`:

```csharp
using System;

var response = await client.WithRawResponse.Messages.Create(parameters);
Console.WriteLine(response.StatusCode);
Console.WriteLine(response.Headers);
```

For the status, read `StatusCode`; for the response headers, read `Headers`. If the code needs the `HttpResponseMessage` itself, the property to use is `RawMessage`.